Claude in Chrome exports through the Compliance API work best as a recurring job, not a single pull. Two things shrink what a Claude Enterprise organization can retrieve over time. Retention can remove a conversation before it has been exported, and a user's deletion of a remote session or a chat ends the API's return of its message content. Running the export on a regular schedule addresses both.